**Baseline access for a Claude artifact installed as a desktop app: what can it do?**

At the baseline level, called Default, the app can only do what it would be able to do in a browser. Default is one of three permission levels in Claude's "Install as app" feature, which turns artifacts into Mac and Windows apps and was announced in beta on November 24, 2026. The other two levels are App permissions and Full computer access. At both of those, the app asks for further abilities, and you choose how much to allow.